**Q: How do I create the agent and the environment in the OpenShell quickstart for Claude Managed Agents, and does it matter where I run the command?**

Use `ant apply`, and the location does matter:

```sh
ant apply --dry-run .    # shows the plan
ant apply --yes .        # creates both, writes claude-lock.json
```

The first command shows the plan. The second creates the agent (`./agents/openshell-demo.md`) and the environment (`./environments/self-hosted.yaml`) and writes `claude-lock.json`. Healthy output lists both files as `created`, and a later run says `Everything is up to date`. Run the commands from the quickstart's own directory, `managed-agents/self-hosted-sandboxes/openshell` in anthropics/claude-quickstarts, and never from the parent, because `ant apply` walks the directory it is given.